**Fresh machine, and my very first `ant` CLI sign-in was `ant auth login --profile admin --admin`. How should I wrap up when the organization work is finished?**

That sign-in made `admin` the active profile, the one that `ant` commands use when they name no profile. Normally you'd switch back to the profile that was active before, but here you have no other profile. Run this instead, so that `admin` doesn't stay active:

```bash
ant auth logout --all
```

It revokes the tokens on the server and removes every profile and credential. If you also unset `ANTHROPIC_API_KEY` and exported `ANTHROPIC_AUTH_TOKEN` in the admin shell, undo that separately: close the shell, or unset the token and set the key again if you use one.